**I pass the entire Inference hooks secret string straight in as the HMAC key, like I do for other webhooks. Correct?**

That gives the wrong key. An Inference hooks signing secret (a Claude Enterprise feature) is encoded: strip the `whsec_` prefix, then decode the remainder with a standard base64 decoder to get the key bytes. Avoid URL-safe decoders, which yield wrong bytes whenever the secret contains `+` or `/`, and most secrets do. Inside a Python verifier that returns `False` to reject:

```python
try:
    key = base64.b64decode(secret.removeprefix("whsec_"), validate=True)
except ValueError:
    return False
if not key:
    return False
```

The first check turns a misconfigured secret into a rejection instead of a crash. The second matters because anyone could forge a signature against an empty key.